# Troubleshooting Claude API Calls in Python: Zero Cache Reads, Empty Thinking and 400s

**`response.usage.cache_read_input_tokens` is always zero.** This field counts tokens served from the prompt cache, whose lower price depends on the model. If requests with a supposedly identical prefix never read from it, something is silently changing that prefix. Search the system prompt for `datetime.now()` or a UUID, check for unsorted `json.dumps()` output, and confirm that the tool set stays constant. Compare `cache_creation_input_tokens` (cache writes, about 1.25x cost) and `input_tokens` (uncached, full cost) to see where the input went.

**The thinking text prints as empty.** First confirm that you read the right attribute: loop over `response.content`, take `block.thinking` when `block.type` is `"thinking"`, and take `block.text` when it is `"text"`. Then check `display`. Fable 5/5.1/5.2, Mythos 5/5.1/5.2, Opus 4.7+ and Sonnet 5+ omit thinking text by default. Request a summary with this argument:

```python
thinking={"type": "adaptive", "display": "summarized"}
```

**Claude Opus 5 thinks although the request has no `thinking` parameter.** That is its default. Omission runs adaptive thinking, the form with no fixed token budget, on Claude Opus 5, whereas on Opus 4.8 and Opus 4.7 it meant no thinking.

**Disabling thinking on Claude Opus 5 returns a 400.** Look at `output_config.effort`. The setting `thinking={"type": "disabled"}` works on Claude Opus 5 only at `high` or lower, so combining it with `xhigh` or `max` is rejected. Lower the effort, or drop the disabled setting and let adaptive thinking run.